**`policy_attestations` in Update User Profile**

`policy_attestations` is an optional body parameter of the Claude API's beta Update User Profile endpoint, `POST /v1/user_profiles/{user_profile_id}`. It is a map keyed by attestation key, for example `efs_edc_20261119`, and it is merged into the profile's stored set. Each value says how the platform established the attestation and replaces the stored value whole. A key sent with `null` is withdrawn, and keys not provided are unchanged. Only attestation keys that Anthropic has published are valid, and any other key is rejected. The parameter needs the `platform-efs-attestation-2026-11-05` beta header, and only platforms that Anthropic has approved for this can send it.